Kwame, an embedded engineer, often has just one thing to ask while working in his shell. He has been starting a full Claude Code session, typing the question, reading the answer and then quitting, which feels like too much ceremony for a single query. The `-p` flag covers this case. The shell command `claude -p "query"` runs a one-off query and then exits:

```bash
claude -p "explain this function"
```

He types it at the terminal prompt, not inside a running Claude Code session. It differs from `claude "task"`, which also takes quoted text but uses it as the first prompt of an interactive session. Kwame picks `-p` when he wants one answer and his shell back.